Samir's startup keeps all its code on github.com, and he is tired of distributing and renewing git credentials on each host that runs cloud sessions through the Claude Code self-hosted runner (public beta on Team and Enterprise plans).

With `--use-anthropic-git-proxy`, the runner clones github.com repositories via the Anthropic git proxy instead of customer-managed git auth. The option is off by default, and its environment form is `CLAUDE_RUNNER_USE_GIT_PROXY=1`.

```bash
--use-anthropic-git-proxy --capacity 1
```

The runner refuses to start unless `--capacity` is 1 and git is version 2.32 or later, so Samir checks `git --version` in his image first. Claude Code itself must be v2.1.267 or later. The proxy option also supersedes the rewrite flags, `--git-host-rewrite` and `--git-ssh-rewrite`, which alter source URLs before cloning.